**`claude agents` and other additions in Claude Code 2.1.50**

`claude agents` is a CLI command that lists all configured agents, added in Claude Code 2.1.50.

```bash
claude agents
```

The release also added `startupTimeout` configuration for LSP servers and the `CLAUDE_CODE_DISABLE_1M_CONTEXT` environment variable, which disables 1M context window support. In addition, Opus 4.6 in fast mode began including the full 1M context window.